Pinned versions don't outlive their Skill on the Claude API. If a custom Agent Skill, an uploaded folder of instructions, scripts and resources, has had five versions published, removing the Skill removes those five as well. That includes any version a Messages API request names by its `skver_...` ID. The Python SDK method with this effect is `skills.delete`:

```python
import anthropic

client = anthropic.Anthropic()

client.skills.delete(skill_id="skill_01AbCdEfGhIjKlMnOpQrStUv")
```